Letting a model move the pointer and type on a desktop exposes users to risks that an ordinary Claude API request does not, and going online makes those risks larger. A developer shipping such a feature should therefore hold it back until end users have been told about the relevant risks and have consented. The feature in question is Claude Platform's computer use tool, and the disclosure and consent should come before it is switched on.